A computer science student, Mateo, can copy login code for Zoom but cannot explain it, and his project review is next week. He wants the ideas first.

The `zoom-oauth` skill in the Zoom plugin for Claude (a partner-built plugin in Anthropic's knowledge-work-plugins repository) keeps that background in its `concepts/` folder, one topic per file:

- `oauth-flows.md` describes the four flows: S2S (server-to-server), User, Device and Chatbot.
- `token-lifecycle.md` covers expiration, refresh and revocation.
- `pkce.md` explains PKCE (Proof Key for Code Exchange) security for public clients, meaning apps that can't keep secrets.
- `scopes-architecture.md` compares Classic and Granular scopes.
- `state-parameter.md` shows how the `state` parameter gives CSRF protection.

The skill's quick-start path has newcomers choose a flow and then study the token lifecycle before implementing anything, so Mateo reads those two files first.